**`/workspace` in re-archived and post-backup sessions**

`/workspace` holds session files that two groups of sessions lose after a self-hosted Claude Managed Agents database restore. The first group is the sessions you have just archived again because they ended after the backup. The second is the sessions that are newer than the backup. Both lose those files once sandboxes start, so copy them out while sandboxes are still stopped.